**Handover note for the next on-call engineer: our MCP tunnel**

You are inheriting our Claude Enterprise MCP tunnel. These are the network details to remember between incidents.

**Read Anthropic's notices.** Our firewall names the two hostnames of the tunnel client (`tunnel-client`) exactly: `elm.relay.anthropic.com` and `maple.relay.anthropic.com`. Anthropic announces a new hostname before adding it. Switching the rule to `*.relay.anthropic.com` would spare us a firewall change when that happens.

**Leave the `api.anthropic.com` rule open.** It can look idle after installation. The setup component (`setup`) needs it on 443 TCP whenever it runs with a setup token, which includes a future replacement of the certificate authority (CA).

**Watch for new limits on the forward proxy.** We asked the network team to allow the tunnel stack's connections to Anthropic, the only stack traffic that uses the proxy, and to cap neither the duration nor the size of the tunnel client's connections. Closing one of those long-lived connections ends the calls on it. The request applies to any forward proxy, with or without TLS interception.

**Know the two 403s.** Our organization has a Claude IP allowlist. When an egress address is absent from it, either setup fails with 403 as it runs, or the tunnel client writes `HTTP 403 Forbidden` to its log as it connects. Those are the two times Anthropic checks the address.

**Look back a full day.** A tunnel client that is connected feels an allowlist change only at its next connection, which comes within 24 hours. When a 403 appears, review the previous day's allowlist edits.